**How do I see what each agent session costs?**

*I've been budgeting our Claude Agent SDK service by container hours, since I expected compute to be the big expense. Now finance wants a figure per session. Is that available?*

Yes: cost tracking in the Claude Agent SDK provides token and cost accounting for each session.

The assumption about compute needs revisiting, though. Anthropic token cost typically exceeds container infrastructure cost by an order of magnitude or more. A minimally provisioned container costs roughly $0.05 per hour, whereas one long agent session can spend dollars in tokens. Container hours therefore usually capture only a small part of the bill, and the per-session token and cost figures from Agent SDK cost tracking show where most of the money goes.